**How does Claude Security get turned on for an organization?**

An admin does it. Admins can enable Claude Security, Anthropic's product for scanning code and suggesting security patches, in the admin console. Anthropic provides a getting started guide that lists the setup steps. The product is in public beta for Claude Enterprise. If you are a developer or analyst without admin rights, the practical step is to ask one of your admins to enable Claude Security in the admin console and to follow that guide for setup.